**I copied a metadata server URL ending in `?audience=https://api.anthropic.com&format=full` without understanding it. What are those two parameters doing?**

Each one shapes the Google identity token that your workload exchanges for Claude API access under Workload Identity Federation.

`audience` names the intended recipient of the token. Set it to the same value that you plan to register on the Anthropic side, which is `https://api.anthropic.com`. A decoded token shows that value in its `aud` claim.

`format=full` makes the metadata server's response carry the `email` claim, the human-readable address of the Google service account, such as `inference-worker@my-project.iam.gserviceaccount.com`. You want that claim present because the Anthropic federation rule should match on `email`, together with `sub`, the account's numeric unique ID. Keep both parameters as you copied them.